**Q: I thought I'd done everything right. My Claude agent has a single pay tool that pauses for human approval, and I added Anthropic's payments block to the system prompt. Can those two clash?**

They can. Your approver sees a request only after Claude calls that tool, yet the "Payments, account numbers, and financial records" block tells Claude not to initiate or send payments, which means not calling it. You have two ways out. One is to add a second tool that merely requests or queues the payment. The other is to treat the agent as one meant to send payments: drop the block's two sentences beginning `Never initiate` and `Prepare the payment request`, and have a person approve every payment call.